Yuki is a backend developer who lives in the terminal. She copies code into a chat window, pastes the answers back into her editor, and assumes that a terminal coding tool would mean paying for a second subscription. She also likes trying new releases as early as she can.

The Claude Ultra plan, a paid plan for individuals, covers both wishes. It includes access to Claude Code, which she can use for her terminal-based coding workflows, under one unified subscription. She doesn't need a separate plan to move her coding work out of the chat window.

Ultra also comes with priority access, which places subscribers among the first to experience new models, features, and products. The plan costs $200 per month on the web, with mobile pricing that may vary by app platform, and it is billed monthly only.